**I use Claude for Education on my laptop and I'd love to have it on my phone too. Do I need a separate login, and is the app worth getting?**

You don't need another login. Sign in to the Claude mobile app with the same university account you use on the web. On iOS, download it from the App Store; it requires iOS 17.0 or later. On Android, get it from the Google Play Store; it requires Android 8.0 Oreo or later. The mobile apps also offer additional features, such as photo analysis and voice dictation, which are a reason to install one.